**I only have Slack's channel ID. How do I get the one the Claude Tag API wants?**

*Q: I know my channel as `C05HJKL6MNP` in workspace `T01ABCD2EFG`, and figured I could pass that straight to an update call. The examples use something starting with `slch_`, though. Where does it come from?*

A: Updates in the Claude Tag API (beta, Claude Enterprise organizations only) take the API's own channel ID, which begins with `slch_`. Get it by listing channels filtered by Slack's IDs. With the Python SDK and an Enterprise Admin API key in `ANTHROPIC_API_KEY`:

```python
import anthropic

client = anthropic.Anthropic()

page = client.beta.organization.claude_tag.slack_channels.list(
    slack_workspace_id="T01ABCD2EFG",
    slack_channel_id="C05HJKL6MNP",
)

for channel in page.data:
    print(channel.id)
```

Store the `channel.id` that comes back in `page.data`, and send it when you change that channel's settings.